Since last quarter, a car rental company's Claude-powered pickup-instructions writer has been served through Bedrock. The cost spreadsheet for its next round of quality tuning still holds first-party Claude API prices, with every input token charged at one rate.

Both details need fixing before an eval hill-climb (rounds of changing the app and rerunning a fixed eval) is budgeted. Token totals from the `usage` fields are multiplied by the per-token prices of the provider that serves the app. First-party prices do not stand in for Bedrock, Vertex or another provider, so the developer looks up Bedrock's rates or asks whoever manages the account. Cached reads are priced below base input tokens, at a price that differs by model, so they get their own line at the rate for the model in use. The corrected product is the cost of one pass at one rep.